After switching a product-description writer to Claude Opus 5.6, a developer finds that every request fails with a 400 error. The old code switched reasoning off for short blurbs and gave it a fixed token allowance for long ones.

Both settings belong to the Claude API's `thinking` parameter, and the new model rejects them. Claude Opus 5.6, Claude Sonnet 5.6 and Claude Opus 5.5 accept only adaptive thinking, written `thinking: {type: "adaptive"}`. Sending `disabled` returns a 400, and so does sending `budget_tokens`.

The repair is to remove both branches and send the adaptive setting, shown here in the Python SDK:

```python
with client.messages.stream(
    model="claude-opus-5-6",
    max_tokens=64000,
    thinking={"type": "adaptive"},
    messages=[{"role": "user", "content": "Describe a wool scarf"}]
) as stream:
    for text in stream.text_stream:
        print(text, end="", flush=True)
```

Dropping `thinking` from the request also works on these three models, and it produces adaptive thinking too.